Sign in to your registry on every host before a Docker Compose deployment of a Claude Enterprise MCP tunnel uses images that you built for a forward proxy. Those images are pinned by digest, in the form `<repository>@<digest>`, through variables in `.env`. If you built only `tunnel-gateway` and pushed it to `registry.example.corp`, the variable to set is `PROXY_IMAGE`. A custom `tunnel-client` is pinned through `TUNNEL_CLIENT_IMAGE` instead.

```bash
PROXY_IMAGE=registry.example.corp/tunnel-gateway@<digest>
```